`reason`, `outcome`, `kind`, `attempts`, `count`, and `cap` add detail to some messages in the diagnostic log records that Claude for M365 sends to a custom OpenTelemetry collector when the add-in logs a warning or an error. Their values are usually a fixed code or a count, and a few hold a short phrase from the add-in's code. One exception applies to `reason`: for a settings document the add-in could not read, it can quote a value from that document.